Default-deny egress in a Kubernetes cluster affects more than the tunnel pods of the Claude Enterprise MCP tunnel Helm chart. Two other kinds of pod need rules that the operator writes. Both must reach DNS and the Kubernetes API server, which is all that `cert-renew` requires. `setup` has a third need, met by allowing either your forward proxy or port 443 on `api.anthropic.com`. The names `setup` and `cert-renew` are values of the label `app.kubernetes.io/component`.